An integration that worked yesterday and now gets an identical 400 from all Compliance API endpoints may have been affected by an administrator disabling the API. Switching it off restores the response given before enablement. A linked Claude Console organization with Enterprise Frontier Safeguards is the exception, since some endpoints stay usable for it during the time the parent organization has the API off. Outside that case, each endpoint returns type `invalid_request_error` with the message "Compliance API is not enabled for this organization".